An Eon customer may want to know how much a department, project, or account consumed on EC2, RDS, S3, Azure, or GCP storage, measured in GB/month or in USD/credits. Consumption questions of this kind, asked across any time range, are handled by one skill in the Eon plugin from the Claude marketplace. That skill is cost-explorer-query.